How does Java code receive the arguments that Claude chose for a tool call? With the beta tool runner in the Claude API's Java SDK, they arrive already parsed into an object of a class that the developer wrote. A lambda takes that object, does the work and produces the result, and the runner invokes it each time Claude requests the tool. The class and the lambda are joined by the static method `BetaRunnableTool.of`, imported from `com.anthropic.helpers.BetaRunnableTool`.

```java
@JsonClassDescription("Multiply two numbers")
static class MultiplyNumbers {
    @JsonPropertyDescription("First factor")
    public double x;

    @JsonPropertyDescription("Second factor")
    public double y;
}

BetaRunnableTool multiply = BetaRunnableTool.of(
    MultiplyNumbers.class,
    input -> BetaToolResultBlockParam.Content.ofString(
        String.valueOf(input.x * input.y)));
```